The Avanquest PDF API Extension, a plugin in the Claude marketplace that gives Claude Desktop access to the Avanquest PDF API, lists five tools that convert a PDF into another format. Their targets are Word, PowerPoint, Excel, text and JSON, in the order shown here:

```
pdf_convert_to_word
pdf_convert_to_powerpoint
pdf_convert_to_excel
pdf_to_text
pdf_to_json
```

Three of the names begin with `pdf_convert_to_`, while the text and JSON tools use the shorter prefix `pdf_to_`.